Every session in Claude Managed Agents points at an agent, so there has to be an agent for it to point at. A PHP script that goes straight to `$client->beta->sessions->create` has nothing valid to put in the `agent` argument. The ordering follows from that dependency: build the agent, then open the session with its ID.

```php
$session = $client->beta->sessions->create(
    agent: $agent->id,              // must refer to an existing agent
    environmentID: $environment->id,
);
```

When agents are provisioned in PHP code, the method that produces `$agent` is `$client->beta->agents->create()`, the required first step in the beta Managed Agents API.